**The Ruby LSP Plugin for Claude Code**

Ruby LSP is a plugin in the Claude marketplace, where it is described as a "Ruby language server for code intelligence and analysis." A language server is a program that analyzes source code and supplies information about it to another tool. The plugin integrates the Ruby Language Server into Claude Code so that Ruby projects get this kind of support, and it is built on Shopify's open-source Ruby LSP implementation.

*File coverage.* According to its listing, the plugin works with five file extensions: `.rb`, `.rake`, `.gemspec`, `.ru` and `.erb`.

*Code intelligence.* For these files, the listing names five features:

- **Go-to-definition** moves from a use of a name to the place where that name is defined.
- **Hover documentation** shows the documentation attached to a symbol, meaning a named item such as a class or method.
- **Code completion** suggests how to finish code that is partly written.
- **Signature help** displays the parameters that a method takes.
- **Diagnostics** report problems found in the code.

*Reading aids.* Three further features are presented as help for reading and understanding Ruby code. Semantic highlighting marks code according to what each part means. Inlay hints are short annotations displayed within the code. Folding ranges identify blocks that can be collapsed from view.